`waypoints/04_protocol_operations.md` is the new file that Step 4 of the clinical trial protocol skill, in Anthropic's `anthropics/life-sciences` repository, instructs Claude to create. It holds Sections 8-11 of the protocol and nothing else. The procedure has Claude generate Section 8, then Section 9 using the results of the sample size calculation, then Section 10 and Section 11, write all four to the file, and confirm that file creation succeeded. A note in the procedure leaves the final concatenation of all protocol sections to Step 5.